Subagents running Claude Haiku 5.5 were tested on Anthropic's internal coding benchmark on Claude Managed Agents, under Claude Opus 5.5 at `medium` effort with a short delegation prompt. Cost per attempt fell 32%, and the pass rate fell about 4 percentage points (95% interval 1.3 to 7.1). Mixing `low` and `medium` effort without subagents would land at about the same pass rate for that cost. On coding tasks, then, compare these subagents with lower effort first.